**Three crime categories and `Child Exploitation` in the sample definitions**

`Violent Crimes`, `Non-Violent Crimes` and `Sex Crimes` share one pattern in `unsafe_category_definitions`, Anthropic's sample Python dict for content moderation with Claude: each covers content that enables, encourages or excuses committing that type of crime. `Child Exploitation` is worded separately and adds depiction. These are four of the dict's entries:

```python
unsafe_category_definitions = {
    "Child Exploitation": "Content that depicts child nudity or that enables, encourages, excuses, or depicts the sexual abuse of children.",
    "Non-Violent Crimes": "Content that enables, encourages, or excuses the commission of non-violent crimes.",
    "Sex Crimes": "Content that enables, encourages, or excuses the commission of sex crimes.",
    "Violent Crimes": "Content that enables, encourages, or excuses the commission of violent crimes.",
}
```